**Which credentials expire after 365 and 825 days on a self-hosted Managed Agents cluster**

Two expiry dates belong on the calendar of anyone who runs self-hosted Claude Managed Agents on a Kubernetes cluster. The 365-day period applies to an environment key, the key that the dispatcher or a polling worker presents to the server. The 825-day period applies to the certificate of the dispatcher, which assigns sessions to sandbox pods. Plan a renewal for each one ahead of its expiry date.